A recruiting-software team paces its resume-screening loop on the Messages API with a per-job token allowance. It is now rebuilding the agent on Claude Managed Agents and can't find where the same setting goes.

The setting is a task budget: `task_budget` inside `output_config`, an advisory token total for a full agentic loop. It is a beta feature used through the Messages API with a supported model, such as Claude Opus 5.6, and the `task-budgets-2026-03-13` header. Task budgets aren't available in Claude Managed Agents. To cap spend there, the team uses session budgets instead.

Two other products also lack task budgets: Claude Code and Cowork. If the team's engineers look for the same token countdown while working in either one, they won't find it. The version of the screening loop that stays on the Messages API can keep its `task_budget`.